**Q: Linked a bank in Claude Personal Finance. No transactions. How long do I wait?**

A new bank can take a few minutes to sync, so start by waiting that long. If the bank asks for a new sign-in, select "Sign in again." The cutoff is a day: if nothing has loaded a day after you linked the bank, either link it again or wait for the bank. When you relink and Claude says the bank is already linked, choose "Switch to the new link," which replaces the old sign-in and makes Claude read only the accounts you share this time. Personal Finance is in beta on Pro, Max, and Ultra plans in the US only.